An application that manages user profiles on Claude Platform on AWS touches three paths, each with its own IAM actions. On `/v1/user_profiles`, `POST` needs `CreateUserProfile` and `GET` needs `ListUserProfiles`. On `/v1/user_profiles/{id}`, `GET`, `POST`, and `DELETE` need `GetUserProfile`, `UpdateUserProfile`, and `DeleteUserProfile` respectively. A `POST` to `/v1/user_profiles/{id}/enrollment_url` needs `CreateUserProfileEnrollmentUrl`. These six permissions take effect with `Resource: "*"`; naming a workspace ARN as the resource does not grant any of them.